Every night, a used-bookshop catalog job asks Claude to tag thousands of titles, and the flood of resulting records buries the handful that the developer cares about, which come from the customer-facing search helper. Her workaround so far has been filtering them out by eye.

The Anthropic TypeScript SDK lets tracing be switched off per client. Passing `false` as the `openTelemetry` constructor option turns off OpenTelemetry tracing for that one client, so the bulk job can use a client that emits no spans (timed records of operations). The search helper keeps an ordinary client, which is traced through the registered tracer provider.

```typescript
import Anthropic from "@anthropic-ai/sdk";

const client = new Anthropic(); // search helper
const quietClient = new Anthropic({ openTelemetry: false }); // nightly tagging
```

The nightly job then sends its requests through `quietClient.messages.create(...)`, and the global tracer provider stays registered for the rest of the process.